**Is there a Claude plugin that handles PDFs beyond just reading them? I'd like to mark one up and fill in its form fields.**

Yes. The Claude plugin marketplace on claude.com lists a plugin named pdf-viewer, and both of those jobs are in its description. It is built around an interactive viewer for PDF files, with annotations for marking up a document and form filling for completing fields. The same viewer offers search, navigation and text extraction. The marketplace listing for pdf-viewer describes it this way: "Read, annotate, and interact with PDF files — interactive viewer with search, navigation, annotations, form filling, and text extraction". That listing also carries an "Add to Claude" link.